Checking pipeline health, auditing opportunity records, writing a forecast, viewing a team's deals, preparing for a one-on-one with a rep and studying closed deals are six separate jobs in Anthropic's sales plugin. In that order, they belong to `pipeline-review`, `crm-hygiene-check`, `forecast`, `team-pipeline`, `rep-context` and `win-loss-review`. The plugin's README, in the anthropics/knowledge-work-plugins repository on GitHub, lists these six together under the heading "Pipeline and forecast".